**`shopping-agent/core` in anthropics/commerce-agents**

`shopping-agent/core` is a directory in Anthropic's GitHub repository anthropics/commerce-agents, and it is the Python package `shopping_agent`. It holds everything that the shopping agent's three paths agree on. The shopping agent is a Claude-based agent that a business embeds in its app for customers, and it runs on the Messages API, the Claude Agent SDK and Managed Agents. The path-specific code sits beside the core: the turn loops live in `../runtime-messages-api/` and `../runtime-agent-sdk/`, and the hosted path's server is in `../managed-agents/`.